**`cma-dispatcher`, the sandbox chart, and the `sandbox` service as holding points**

Each `cma-dispatcher` Deployment is scaled to 0 before a self-hosted Claude Managed Agents database restore on Kubernetes. Pods that already exist keep running, so stop every sandbox you suspect individually. Afterwards, leave the sandbox chart alone until you are ready for sandboxes, since upgrading it starts them. Docker Compose has its own controls: stop the `sandbox` service first, and after the restore start `cma-server` instead of the whole stack. Deployments that use `docker-compose.scale.yml` also start the load balancer, `lb`.